**Two ways to package a Plugin upload**

A Plugin can be uploaded to a Claude Enterprise organization as one archive or as separate files. The archive route uses a single `.zip` or `.plugin` file containing everything. The separate route sends one multipart part per file and uses each part's filename to record where the file sits inside the Plugin, such as `skills/review-pr/SKILL.md`. The manifest at `.claude-plugin/plugin.json` has to be among the files in both cases. These are the accepted contents of `files[]` in Create Plugin, the Plugins API's `POST /v1/organizations/plugins`.